**Q: Who's improving MCP account setup and the plan/voting/meet sites?**

Both belong to the initial deliverables of the Model Context Protocol (MCP) Infrastructure Working Group. One deliverable is to improve account, email, and permission provisioning, meaning the way those things get set up for people. Another is to improve MCP's planning, voting, and meeting services, which are found at plan.modelcontextprotocol.io, voting.modelcontextprotocol.io, and meet.modelcontextprotocol.io.

The group improves these shared services together with their current owners, and it cannot take them over without the owners' agreement. Improving the voting service also doesn't extend to setting voting rules, which is out of scope for the Infrastructure Working Group.